`org_entra_tenant_linked` and `org_entra_tenant_unlinked` are activity types in the Claude Compliance API. The first records that a Microsoft Entra tenant was linked to the organization, and the second records that a Microsoft Entra tenant was unlinked from it. Either can be passed to the `activity_types[]` query parameter of `GET /v1/compliance/activities` to list only those events.